Handling one specific cause of a Claude API failure no longer requires parsing the response body. After updating to the latest SDK version, a developer can target the exception class that belongs to a single cause; in Go, the equivalent is a constant. The feature is called error codes and dates from November 4, 2026. Alongside the code itself, the SDK's API error exposes the message and details that the API returned.